**Q: Once a Zoom Rivet app is up, am I right that outgoing API calls go through `client.endpoints.*` while reactions to events live in callbacks?**

That is the split the Zoom plugin's rivet-sdk skill describes. In a running Rivet app, API calls are made through `client.endpoints.*`, the typed REST wrappers on a module client that call the Zoom APIs. Event-driven actions run through callback handlers, which are the functions you registered as listeners earlier, for example with the generic form `webEventConsumer.event("event_name", handler)`. Processing API calls and events is the seventh of eight steps in the skill's Rivet lifecycle, coming after the Zoom Marketplace subscriptions are wired.